**Q: Choosing between the Messages API and Claude Managed Agents for a web-automation bot. Same tools on both, right?**

Not the same. The browser use tool (`browser_toolset_20260801`) and the computer use tool (`computer_toolset_20260801`) are client toolsets, meaning one `tools` entry declares Anthropic-defined member tools that your application executes. They belong to the Messages API, and Claude Managed Agents doesn't currently make them available as agent tools.

Managed Agents has a different lineup: its own built-in agent toolset, MCP toolsets, and custom tools. If your bot depends specifically on Anthropic's browser use or computer use toolset, build it on the Messages API. If you prefer Managed Agents, plan around those three kinds of tools.